**A letter and a reply: one thread pool for everything? (Anthropic Java SDK)**

*The letter.* "Our service calls the Claude API asynchronously, and each callback looks up an order in a database. We already have a fixed-size pool for background jobs. I plan to build a client per module and give that pool to every client, for callbacks and for async streams alike. Is that sound?"

*The reply.* Supplying your own executor is right, since your callbacks block. The builder method is `completionExecutor`, available in the latest version of the Java SDK, and it replaces the executor that starts async requests, processes responses and runs chained callbacks. The rest of the plan needs three changes.

First, build one client for the whole application. Every client carries a connection pool and thread pools, and sharing them across requests is more efficient.

Second, leave the background-job pool out. When the executor you pass is an `ExecutorService`, closing the client shuts it down. It should serve neither another client nor other parts of your program.

Third, keep callbacks and streams off a common bounded pool. An async stream holds a `streamHandlerExecutor` thread until the stream ends. If `completionExecutor` points at the same limited set of threads, a few streams could occupy all of them and delay every other async call.

Create a dedicated executor instead. On Java 21 or later, virtual threads are available:

```java
AnthropicClientAsync client = AnthropicOkHttpClientAsync.builder()
    .fromEnv()
    .completionExecutor(Executors.newVirtualThreadPerTaskExecutor())
    .build();
```

If your runtime is older than Java 21, substitute `Executors.newCachedThreadPool()` in that call.